To fetch, edit or remove one domain in a Claude Tag bundle, a request targets /v1/organizations/claude_tag/bundles/{bundle_id}/domains/{domain_id}. Fetching is a GET and editing is a POST, and the Anthropic Python SDK gives back a `BetaClaudeTagBundleDomain` for both. Removal is a DELETE that results in a `BetaClaudeTagDeletedBundleDomain`. The matching beta methods on `client.beta.organization.claude_tag.bundles.domains` are named `retrieve`, `update` and `delete`, and they expect `domain_id` first with `bundle_id` supplied as a keyword.

```python
# client: SDK client; params: request parameters
edited = client.beta.organization.claude_tag.bundles.domains.update(
    domain_id, bundle_id=bundle_id, **params
)  # BetaClaudeTagBundleDomain
```